How does a developer keep asking Claude Fable 5.1 to batch independent tool calls while an agent loop runs for many rounds? The request is repeated each time a round of tool results goes back to the model. Its content is the usual parallel-calls guidance: make calls simultaneously when nothing links them, make them sequentially when one supplies another's parameters, and never guess missing parameters or use placeholders. On Claude Fable 5.1 in long agent loops, that repeated instruction is sent as a turn-scoped system message.